Whether a member works in Cowork or on claude.ai, a governed request in a Claude Enterprise organization meets the same check, and nothing was installed on the member's device to make that so. The check sits on Anthropic's servers, in the interval between the request leaving the client and the model running, so it spans all of the organization's Claude products. Inference hooks is the name of the feature, and the verdict comes from the organization's AI security server.